Lena opens an empty file to write scoring logic for her code generation prompt and stalls. She knows that she wants "good code" back, but she can't say what her function should look for.

The missing step comes earlier. Claude Academy's course on Claude with Google Cloud's Vertex AI teaches that clear evaluation criteria are needed before implementing any grader, the component that scores model output. The criteria answer one question: "How will we know if our prompt is producing good outputs?" For a code generation prompt, the course suggests three:

- **Format:** the response should return only Python, JSON or regex, without explanation.
- **Valid Syntax:** the produced code should have valid syntax.
- **Task Following:** the response should directly address the user's task with accurate code.

Lena writes these down first and then builds graders to measure them.